The Alteryx plugin is listed in the Claude plugin marketplace on claude.com. Its listing describes three jobs: finding Alteryx assets, answering business questions with Alteryx Auto Insights, and building and running workflows. The stated aim of that work is "governed, repeatable business analysis." Users install it through the listing's "Add to Claude" option.